**A marketplace clone that times out on a large submodule**

Running past the clone timeout while Claude Code clones a plugin marketplace can be caused by a big git submodule in the repository. Older releases pull all submodules, and the submodules nested inside them, whether or not a plugin uses them. Newer releases limit the fetch to submodules in which plugin files are held. That narrower behavior requires Claude Code v2.1.295 or later.